**Q: If everyone reads the same text, what actually differs between the three ELA tiers?**

The cognitive entry point differs. Anthropic's `k12-lesson-differentiation` skill, in its English language arts (ELA) reference, maps the tiers to a progression from supported access to independent analysis. Below students move from supported access to scaffolded production, reaching the task through chunked reading, pre-taught vocabulary, annotation guides and sentence supports. At students have standard engagement: they read the grade-level text and complete the task as designed. Above students do independent analysis or synthesis, going beyond retrieval to author's craft, evaluation, cross-text connection or generative production.